Multiple choice is not always enough. The `AskUserQuestion` tool in the Claude Agent SDK presents Claude's questions as options to select, which does not stretch to a form, a wizard or a workflow with several steps. When an application has to gather structured input of that kind, the developer builds it with custom tools.